To choose a model for a chess-commentary site, a developer sends identical requests to four Claude models on the Claude API and changes nothing but the model name. He treats the result as a like-for-like comparison.

One setting differs silently. The effort parameter steers adaptive thinking, the mode in which the model decides how much to think, and its default varies by model.

| Model | Thinking | Default effort |
| :-- | :-- | :-- |
| Claude Fable 5.2 | Adaptive (always on) | `high` |
| Claude Opus 5.6 | Adaptive (always on) | `medium` |
| Claude Sonnet 5.6 | Adaptive (always on) | `medium` |
| Claude Haiku 5.5 | Adaptive | `medium` |

In his test, Claude Fable 5.2 ran at `high` while the other three ran at `medium`. Setting `effort` explicitly in each request removes that difference. The test plan should also drop any thinking-off variant for Claude Fable 5.2, Claude Opus 5.6 and Claude Sonnet 5.6, where adaptive thinking is always on.